**Q: If I hand `/kb-article` a ticket number, where is it supposed to get the details?**

When a ticket reference is provided, the `/kb-article` skill in Anthropic's customer-support plugin (anthropics/knowledge-work-plugins) tells Claude to look up the full context in three connected tools. From the support platform, it pulls the ticket thread, the resolution, and any internal notes. In the knowledge base, it checks whether a similar article already exists, which informs the choice between updating that article and creating a new one. In the project tracker, it checks for a related bug or feature request. The skill names these tools with the placeholders `~~support platform`, `~~knowledge base` and `~~project tracker`, and it points to CONNECTORS.md for unfamiliar placeholders or for checking which tools are connected.